A mother working evening shifts could rarely sit in on her son's tutoring, and his tutor wanted each lesson to build on the last. Dojo Tutor, ClassDojo's tutoring product, uses Claude on both sides of that problem. Before a session, Claude helps tutors prepare by analyzing previous sessions and creating custom lesson plans. Claude also generates highlight reels from tutoring sessions so that families can see their children's progress. Anthropic's ClassDojo case study quotes one parent on the video highlights: "I love seeing their interactions because when I'm present, my child often hesitates before responding to the tutor. This feature gives me insight into their sessions without having to be there." The mother could follow her son's progress through those reels after work.